**Q: Inline agent vs. predefined agent in a Managed Agents workflow run. Difference?**

The difference is where the agent's definition comes from. In Claude Managed Agents dynamic workflows (beta), a workflow is a program that the session's agent writes to run other agents. An inline agent is one that this program defines itself. A predefined agent is one you list in `predefined_agents` under the `workflows` setting (`predefinedAgents` in Java and PHP, `PredefinedAgents` under `Workflows` in C# and Go).

During the run, the two kinds share two traits. Each gets its own session thread, and each works on a prompt that the workflow program wrote, including the predefined ones.